**Q: Which skills ship with the productivity plugin in anthropics/knowledge-work-plugins?**

The README for Anthropic's productivity plugin lists two skills.

The first, `memory-management`, is the plugin's two-tier memory system. It uses CLAUDE.md for working memory and a memory/ directory for deep storage. The second, `task-management`, provides markdown-based task tracking through a shared TASKS.md file.

These skills are listed separately from the plugin's slash commands, which are `/start`, `/update` and `/update --comprehensive`. They correspond to two of the plugin's three main features, workplace memory and task management, with the third feature being a visual dashboard.